**Q: Worst case, giving Opus 5.5 access to a smarter helper model can only lift my scores, can't it?**

Anthropic's Chartography results don't support that. On this chart-reading benchmark on Claude Managed Agents, Claude Opus 5.5 ran at `low` effort as the executor (the model doing the task), with Claude Fable 5.1 configured as an advisor that it could consult. It consulted the advisor on only 1 of 300 tasks. Its three runs with the advisor configured scored 59, 63 and 63, compared with 70, 68 and 68 alone. Run-to-run spreads on this benchmark were up to 10 points, but no gain appeared. Configuring an advisor doesn't mean the executor will use it, so measure your consult rate.